Oskar maintains an internal integration that reads Claude Tag network rules, and its log says only "403" when a lookup fails. He wants to know how many distinct cases can hide behind that status.

The Claude API's beta Get Bundle Domain endpoint, `GET /v1/organizations/claude_tag/bundles/{bundle_id}/domains/{domain_id}`, retrieves one Bundle Domain (a network rule of a Bundle) and lists four error codes of its own. All four come with HTTP status 403:

- `api_key_scope_missing`
- `claude_tag_writes_not_enabled`
- `compliance_configuration_restricted`
- `organization_level_scoped_api_key_required`

Because the status is identical, it cannot tell these cases apart. Oskar adds the value of `error.details.error_code` from the response body to his log line. His handler also keeps a fallback branch, since the method can return the API's general HTTP errors too.